The `read_only` marking on a memory store controls one thing in a Claude Managed Agents self-hosted sandbox: local changes are not uploaded back to Anthropic. The SDK worker (`EnvironmentWorker` in Python, TypeScript or Go) still places the store's files under `/mnt/memory/<store-name>/`, and the agent's `bash` tool can modify them there. Later tool calls in that session read the modified copy until the hosted store next changes that memory. Operators who need the agent's local view to stay intact have two options: disable `bash`, or mount the memory path read-only.